Klue is a connector listed in the Claude marketplace, where its summary line reads "Access competitive intelligence, win-loss, & deal support." Its listing says that connecting Klue to Claude gives users instant, cited answers, and that those answers are based on trusted competitive intelligence and win-loss data. These descriptions of speed and trustworthiness are the listing's own claims.